A moving company's agent reads inquiry emails from the public and also reserves trucks. The developer's stopgap is a system prompt line telling it to ignore odd requests, and she wants something structural.

On Claude Managed Agents (beta), those emails are untrusted input, meaning text that someone outside the team can write. When an agent must read such text and also act, three designs are recommended:

1. **A person approves.** Set the `always_ask` permission policy on the powerful tool, so each call waits for approval.
2. **One narrow custom tool.** The application runs the tool, checks its input and holds the credential.
3. **Reading split from acting.** A lead agent directs a fetcher and a writer in one multiagent session.

A single reservation tool suits the mover. Anthropic's example support agent, which reads customer tickets, also takes the narrow custom tool design and does not use the split.